mcp-server-fhir, the experimental FHIR server in the anthropics/healthcare repository, offers twelve read tools, all carrying the `readOnlyHint` annotation:

```
status()
capability()
search_patients
get_patient
search_conditions
search_observations
search_medication_requests
search_allergies
search_document_references
get_document_content
search_resource(type, params)
read_resource(type, id)
```

Most are named for one kind of clinical record. The final two take a resource `type` as an argument, with either search `params` or a resource `id`.